The claude-md-improver skill from Anthropic's claude-md-management plugin lists testing approaches that worked among the things to record in a CLAUDE.md file, on the grounds that this "Establishes patterns that work." The sample in its update guidelines names a helper for API endpoint tests and a preferred way of mocking:

```markdown
## Testing

For API endpoints: Use `supertest` with the test helper in `tests/setup.ts`
Mocking: Factory functions in `tests/factories/` (not inline mocks)
```